`ANTHROPIC_API_KEY` is the setting that chat depends on in the ACME Travel example of anthropics/commerce-agents. It can be placed in the `.env` file at the root of the repository or set in the environment. The key is not needed for everything: browsing the catalog works without it, and so do the merchant portal's widgets.